**When one question to Claude needs several tools**

Some user questions cannot be answered with a single function call. Finding the date 103 days from today, for example, takes the current date first and a date addition second. In an application on Google Cloud's Vertex AI that offers Claude multiple tools (server-side functions that Claude can request), Claude may call them in sequence and give its answer only after the last result arrives. The application code must carry this exchange through on its own. The pattern is called a multi-turn conversation with tools.